A payroll assistant on Claude Sonnet 5.6 kicks off a month-end calculation. To buy time, the app returns a plain `tool_result` with the text "still working on it", and the developer assumes that those words keep the call open.

They don't. Async tools on the Messages API distinguish two kinds of result by the `status` field. A running result is a `tool_result` block with `status: "running"`, and it leaves the call open. A final result is any other `tool_result` block, and it ends the call. The developer's placeholder lacks that status, so it counts as final. The fix is to set `status: "running"` on the placeholder, then send the payroll totals later in a block without it. Async tools are stable on select models, including Claude Sonnet 5.6.